A financial planner at a manufacturer has two jobs for Claude today: tidying a one-sheet expense list, and extending a handed-down forecast in which a single assumption ripples through four tabs. He wants to know which Claude model suits each.

Sonnet handles simple spreadsheets well, so it fits the expense list. For the forecast, Opus 5.5 is the recommended choice. Inherited financial models with cross-sheet dependencies benefit from the deeper reasoning of Opus 5.5, which results in fewer formula errors, better recognition of the model's patterns, and polished output files whose formulas, formatting and annotations remain intact.

The trade-off is speed, since Opus 5.5 takes extra time per response. He picks Opus 5.5 for the multi-tab model and accepts the wait.